After a refactor, a startup's gateway joins all system entries into one string for simpler handling. Soon Claude Code sessions routed through it to `api.anthropic.com` appear to have lost their system prompt entirely, and the engineer on call can't see why.

The merge is the cause. Claude Code puts an attribution block (client name, version and a fingerprint derived from the conversation) at the start of the system prompt. When a merged block begins with the attribution header, `api.anthropic.com` counts the whole block as attribution and drops everything that was merged into it. The rest of the system prompt disappears along with it.

The repair has two parts. The gateway should leave the attribution block in its own entry of the `system` array, and it shouldn't convert `system` to a single string.